**My chat app hit a refusal on turn three, and the fallback model answered. Where should turn four go if I care about cost?**

Send it to the model that answered. On Claude Platform, a fallback is a retry of a refused request on another model. After one happens, keeping the conversation's later turns on the fallback model saves an attempt on the first model that is likely to be declined again. Such an attempt can cost money, because some refusals are billed and the retry is a separate charge on top.

There is a trade-off. You give up the first model for those turns. If Claude Opus 5.5 declined and Claude Opus 4.8 answered, the later turns you route this way get their replies from Claude Opus 4.8.